To let Claude search, read, and operate the live web, the Claude marketplace offers a plugin that supplies two things: a browser running in the cloud and a web agent that works in it. Browser automation, web scraping, web search and page fetching all fall within its coverage. That plugin is TinyFish, and its page is claude.com/marketplace/plugins/tinyfish-connector.